# A conversation about a newsletter app's eval runner

Two engineers are building an eval with the claude-api skill. Their Claude app drafts an HTML newsletter, saves it to a database and emails it.

**Priya:** I found the system prompt and the model string. Can the runner call the Claude API with those?

**Tom:** That would skip our retry logic, the tool wiring and the code that assembles context. The eval needs to exercise everything between the input arriving and Claude being called, so the runner shouldn't rebuild the call.

**Priya:** Calling the real entry point sends real email on every case.

**Tom:** Then it isn't safe to run N times in a row. The rule is to pick what's closest to production while still being safe to repeat. Two options remain. We can hit the prod endpoint with test or mock user IDs, which isolates the activity on a test account that's easy to clean up. Or we can write a thin test-mode wrapper that mocks only the DB write and the outbound email.

**Priya:** The wrapper, then. Where does the newsletter file go?

**Tom:** Under the variant directory, attached to the trace turn that produced it, with a `ref` relative to the flow root:

```json
{"role":"assistant","content":"...","attachments":[{"kind":"html","ref":"baseline/out/case_3.html"}]}
```

**Priya:** Should I screenshot it as well, or count on the fenced block in the response?

**Tom:** Neither. Each artifact gets one slot, `Turn.attachments`, and the full viewer renders it from there. That viewer also suppresses its inline-render toggle on any turn with attachments, so the fenced block wouldn't render on that turn anyway.